After her firm started using Claude in meetings, Ingrid, the workplace tools administrator, pulled a usage breakdown and found the meetings figure smaller than she expected.

She used `group_by[]=product` on the Claude API's Get Token Usage By Dimension endpoint, `GET /v1/organizations/analytics/usage` (beta; `read:analytics` or Admin API key). There, `claude_meetings` covers only work that Claude Meetings runs for the organization rather than for a user account, and not even all of that. Some of this organization-level work is reported under `claude_code`, including work from before the organization's reports began to show `claude_meetings`.

Other Claude Meetings usage, such as Claude using a member's connectors in a meeting, is reported as that member's own usage and not under `claude_meetings`. Ingrid should therefore treat the row as a partial view of Claude Meetings, and remember that her `claude_code` row may include some meetings work.